The events `role_assignment_granted` and `role_assignment_revoked` carry plugin sharing activity on the Compliance API Activity Feed for Claude Enterprise. A share given in claude.ai appears as the first, and a share withdrawn in claude.ai appears as the second. The Plugins API treats shares as read-only: `GET /v1/organizations/plugins/{plugin_id}/shares` returns who a member has shared their own plugin with.